**Q: Admin API, EFS workspace tied to one customer's bucket. Which fields?**

On Claude Platform, make the Admin API create-workspace call with a credential that can attach storage. A workspace with Enterprise Frontier Safeguards (EFS) linked to a customer who holds their own bucket takes these settings:

| Field | What goes in it |
| --- | --- |
| `user_profile_id` | The user profile ID of the customer |
| `safeguards_storage` | The customer's bucket that you registered |
| `transcripts_storage` | That same bucket again |
| `external_key_id` | The customer's key, when you registered one |

The first field creates the link between workspace and customer. The last depends on whether you did the optional key setup. The fields are the same for Amazon S3 and Google Cloud Storage buckets.